# How to turn off access between chats and tasks for all users of Claude Desktop on 3P

In Claude Desktop on third-party (3P), Claude reads a user's other chats and tasks through a search and a list of tasks. An administrator can turn off both for everyone.

1. Open the configuration source that applies on the device.
2. Add these tool names to `disabledBuiltinTools`:

```json
[
  "mcp__session_info__list_sessions",
  "mcp__session_info__read_transcript"
]
```

3. Check the side effects below before you roll out the change.

**One name or both.** Either name alone turns off the search. List both to turn off the search and the list of tasks.

**Project chats.** A project chat is the conversation in which Claude starts a thread for each piece of a project's work and reads what the threads write. Listing `mcp__session_info__read_transcript` removes project chats.

**Artifacts.** While either name is listed, Claude in a chat can't open the live artifacts, designs, and slide decks that other sessions made. Claude in a task can still open them.

**The user toggle is not a substitute.** In Claude Desktop 19.56994.0 or later, users have a **Search and reference chats** toggle under **Settings > Your Claude**. It starts on, except in a HIPAA-ready organization on the Enterprise Admin Console, where it starts off. A toggle that starts off stops only the search. In a task, Claude can still list and read the user's other tasks, and in a chat it can still open the artifacts of other sessions. To stop both, such an organization lists both names shown above.